Any storage bucket set up for a Claude API user profile, for use with Claude on Google Cloud's Agent Platform, has to carry a particular label value. That value stays the same permanently. To find it, call the beta endpoint `GET /v1/user_profiles/{user_profile_id}/providers/google/data_controls` and read `bucket_label_value` from the `BetaGoogleManagedDataControls` object that comes back.